An office coordinator with no programming background wants a small interactive tool that her team can use again every month, but the developers have no time for it. She asks whether companies let people like her build such things themselves. Jamf does, according to Anthropic's case study of the company. Claude Cowork has been enabled across all Claude Enterprise licenses at Jamf since early 2026. The case study describes Cowork as giving non-technical employees a way to build interactive, reusable tools without engineering involvement. Jamf enabled it for all of those licenses, so access was not limited to technical staff. The case study's example of this kind of building is Jamf's Facilities Director, who created a dashboard of office patterns with Claude and no technical assistance.